A quantity range and a set of quantity breaks call for different quotes, so an intake record has to show which one the customer gave. For a request like "500 to 2,000 depending on the program", the endpoints are recorded and the entry is noted as a range. For breaks, each one gets a separate entry that includes its unit of measure. This handling is specified by the customer-inquiry-intake skill in Anthropic's Claude for Manufacturing plugin.